# Design note: storing Message Batch records

Our service submits nightly jobs to the Claude API's Message Batches API, which processes many Messages API requests at once. Each `POST /v1/messages/batches` call returns a `MessageBatch` object, and this note sets out how we persist it.

**Identifier.** We key each row on `id`, the unique object identifier, and store it as variable-length text with no pattern check. The format and length of these IDs may change over time, so a fixed-width column would be fragile. We skip a column for `type`, because its value for these objects is always `"message_batch"`.

**Deadline.** Both `created_at` and `expires_at` arrive as RFC 3339 datetime strings and map to required columns. A batch expires and ends processing at `expires_at`, 24 hours after creation, so the scheduler treats that time as the limit for a job.

**Nullable timestamps.** The `cancel_initiated_at` column allows null, since the API specifies it only if cancellation was initiated. The `archived_at` column allows null as well. It records when the batch was archived and its results became unavailable, so the dashboard hides the download link for any row where it is set.

**Counts.** We keep five numeric columns that mirror `request_counts`: `processing`, `succeeded`, `errored`, `canceled` and `expired`, each defaulting to 0. Their sum always equals the number of requests in the batch, which gives us a simple integrity check against the submitted total.

**Rejected idea.** A live progress bar based on `succeeded` was proposed and dropped. Requests leave `processing` only once the entire batch has finished processing, and the other four counts remain zero until then. The bar would therefore stay empty for the whole run.